**How allow rules, deny rules and the permission mode combine in the Claude Agent SDK**

If you have written allow rules and deny rules for an agent, they are only part of the permission picture. The Claude Agent SDK, in Python and TypeScript alike, considers those rules alongside one more setting and follows a fixed order of evaluation. That setting is the active permission mode, which expresses the level of human oversight you want. Check the rules and the mode together when working out what your agent is permitted to do.